**Receiving each message batch in a callback across all pages (Java)**

In a Java service built around `CompletableFuture`, paginated Claude API results can be delivered to a lambda one item at a time. There are two steps with the Anthropic Java SDK: `thenAccept` receives the first page when the future completes, and `subscribe` registers the lambda that gets every batch, including those on later pages. The object being subscribed to is an `AsyncStreamResponse` from `com.anthropic.core.http`, which is the asynchronous client's result for `autoPager()`.

```java
CompletableFuture<BatchListPageAsync> pageFuture =
    client.async().messages().batches().list();

pageFuture.thenAccept(page ->
    page.autoPager().subscribe(batch -> {
        System.out.println("Found: " + batch);
    }));
```